**A header and a parameter that work together**

For a Claude API turn to be able to pause and continue later, the first request carries both a beta header value and a body parameter, as this Python SDK call does:

```python
client = anthropic.Anthropic()

with client.beta.messages.stream(
    model="claude-opus-5-6",
    max_tokens=32768,
    messages=[{"role": "user", "content": "Write a 20,000-word guide to SQL indexes."}],
    resumption={"type": "enabled"},
    betas=["resumption-2026-10-08"],
) as stream:
    response = stream.get_final_message()
```

The pair turns on Resumable Messages. Use of this beta is governed by the Beta Services section of the Service Specific Terms and by the customer's agreement with Anthropic, such as the Commercial Terms of Service.